Whether calls to a Claude application finish in time depends on the slow ones, and a median describes only the middle request. When the caller is software working to a time limit, the usual measure is therefore the duration of the entire call at a high percentile, set against that limit. The `/claude-api latency-optimize` workflow applies this default to what it terms a machine caller with a deadline.